**How SEP-3398 handles missed MCP SDK milestones**

SEP-3398, a Model Context Protocol (MCP) process proposal accepted 2026-10-14, says what happens when an SDK misses its beta or stable milestone. The miss is escalated to the Core Maintainers and the SDK Working Group, and it is disclosed in the release guidance. Two things do not follow from it: the specification's publication is not postponed for an individual SDK's delay, and that SDK's tier does not change automatically. Decisions about tiers stay with the existing SDK tiering policy.